How many Business Associate Agreements (BAAs) a Claude in Microsoft Foundry customer needs depends on where the deployment is hosted. A deployment hosted on Azure calls for two, one with Anthropic and one with Microsoft. The Anthropic BAA is required under either hosting option, as is having the HIPAA configuration enabled on the Azure subscription. With those in place, Claude in Microsoft Foundry is an eligible service for HIPAA readiness.